Registering an OIDC identity provider as a federation issuer lets its tokens assert workload identity on Claude Platform, but a separate resource decides which service account and which scopes those tokens map to. Managing that mapping through the Admin API takes an `org:admin` access token; a Console Admin API key (`sk-ant-admin...`) isn't accepted. The resource that holds the mapping is the federation rule, whose IDs look like `fdrl_...`.